`allowedPluginMarketplaces` (beta), the setting for admin-configured plugin marketplaces in third-party (3P) deployments, widened its reach in Claude Desktop v1.32352.0 (2026-08-17). From that version the configured marketplaces applied to Code sessions as well as Cowork. The change included plugins that were automatically installed and plugins marked as required.